The Intuit Mailchimp plugin for Claude, which creates marketing campaigns, has 12 tools in its Claude marketplace listing. In the order given there, they are `campaign-planner`, `edit-campaign`, `save-to-mailchimp`, `get-email-themes`, `replace-image`, `edit-text`, `apply-theme`, `set-active-campaign`, `get-enrichment`, `get-campaign-content`, `generate-image` and `scrape-product-images`.